How long should a rollout runbook pause after the storage setting is saved? A developer at a glassware factory, preparing an internal defect-report classifier, has written "wait a bit" and wants a real signal.

For Enterprise Frontier Safeguards (EFS), in beta on Claude Platform, the signal comes from the bucket. Send only test requests with no sensitive data, watch for the first new object under `slab/` or `safeguards-data/slab/`, and wait 10 minutes after it arrives before sending real traffic.

Until the bucket selection takes effect, Sealed Safety Data (encrypted prompts, responses, and model reasoning) might go to Anthropic-managed storage, even from a new workspace. The single exception is an existing workspace on **Legacy ZDR** (Legacy Zero Data Retention) that gets its first bucket.

If another workspace already writes to the bucket, new objects don't show that this change took effect, so ask your Anthropic account team before sending real traffic.